Nova is a platform built by Power Digital, a marketing agency, for its own teams and for its clients. It runs on Snowflake, and clients connect their data through it. Nova powers reporting, in-house tools and models that improve marketing performance. Anthropic described the platform in its September 23, 2026 article about customers buying through Claude Marketplace.